**I can't find a "reset breaker" button anywhere in the Inference hooks settings. What am I missing?**

The control you want is **Enforce verdicts**. In Inference hooks for Claude Enterprise, the circuit breaker trips after sustained webhook failures attributable to your AI security server, and your server is no longer contacted while it's tripped. Manual recovery takes two steps, in this order:

1. Fix the AI security server.
2. Turn **Enforce verdicts** back on, on the Inference hooks settings page. This resets the breaker.

Configuring Inference hooks requires the `organization:manage` permission, which only the **Owner** and **Primary owner** roles hold. The **Admin** role doesn't have it.